Before a weekly leadership meeting, a regional sales manager usually switches between a chat window and a separate reporting tool to see his numbers visually. He would rather stay in one place.

Coefficient SuperAgent, a data agent in the Claude marketplace that answers questions about company business data, shows its results directly in Claude. Results can appear as charts, dashboards and data tables. The manager can also open his dashboards in Claude, and their filters work there, so he can narrow a dashboard in the chat itself. A chart, a table of figures and a filtered dashboard can all be viewed in Claude while he prepares.